**The worker's log and lost memory changes**

The worker's log is the only place that shows a memory change lost to a sync conflict in a Claude Managed Agents self-hosted sandbox (beta). A conflict means a memory changed in both the store and the sandbox since the previous sync. For an `access: "read_write"` store, when the store's changed version overrides the agent's edit or deletion, the worker logs a warning. The tool call had succeeded, and the agent is told nothing about the loss.